Strict tools, which are Claude API tools defined with `strict: true` so that Claude's inputs follow their JSON Schema, have their schemas compiled and then cached. The API keeps these compiled schemas separately from message content, meaning prompts and responses. Storage is temporary: a tool schema remains cached for up to 24 hours since its last use.